**Four layers of a qualifying CA for an MCP tunnel in Claude Enterprise**

A certificate authority (CA) that you supply to an MCP tunnel in Claude Enterprise can be examined from the outside in. Each layer below applies under either certificate option.

**The file.** It holds one PEM-encoded certificate and is no larger than 8 kB. A bundle of several certificates doesn't qualify, however small it is.

**The signature.** The certificate is signed with SHA-256 or something stronger.

**The extensions.** Three are required. `BasicConstraints` states `CA:TRUE` and is marked critical. `KeyUsage` has `keyCertSign` among its values. `SubjectKeyIdentifier` is present.

**The role.** The CA is a private root, it is self-signed, and it is dedicated to the tunnel. Intermediate CAs and publicly trusted roots both fall outside that type.

Passing the first three layers says nothing about the fourth. Consider an intermediate CA, meaning one that was signed by another CA rather than by itself. It can be a single 2 kB PEM file with a SHA-256 signature and all three extensions. It also uploads without an error. Yet if the tunnel has no other CA, each request through the tunnel fails.

This case illustrates a wider rule: a successful upload doesn't prove that the CA meets every requirement. The upload is one piece of evidence and no more, so any server certificate that you issue from the CA should be checked as well.

These four layers are not the whole list. Validity and key rules also apply, and parts of those depend on whether you chose **Your own CA** or **Your own server certificate**.